**Q: `gh` works in my Mac's terminal but fails TLS verification whenever Claude Code runs it. Are my certificates bad?**

The usual cause is the Bash sandbox. By default, Claude Code's Bash sandboxing blocks access to the macOS service that verifies TLS certificates, so programs such as `gh`, `gcloud`, and `terraform` can fail verification inside it.

Add a pattern such as `gh *` to the `sandbox.excludedCommands` list so that the program runs unsandboxed. Excluded commands get the same access to files and hosts that you have, so keep patterns narrow.

If you use a custom TLS proxy and certificate authority, look at the `sandbox.enableWeakerNetworkIsolation` setting. It carries a risk, because it can let data leave through that macOS verification service.